Nothing in the policy of the claude-quickstarts OpenShell demo stops a Claude Managed Agents agent from creating its own program and executing it. Whatever the agent runs this way is still subject to the file and network rules that NVIDIA OpenShell enforces on the sandbox. It is possible because two locations allow both writing and executing: `/workspace` and `/tmp`.